**`claude --help` in a GitLab job**

`claude --help` shows the options that the installed Claude Code supports. It is useful in GitLab CI/CD jobs (the integration is in beta) because exact flags and parameters may vary by version of `@anthropic-ai/claude-code`. Run it inside the job, so that the output reflects the version that the pipeline uses:

```yaml
script:
  - claude --help
```

Compare the result with the flags that your job passes, such as `-p`, `--max-turns` or `--allowedTools`.